An auditor reviewing a game studio's Claude Code setup asks whether every report connected to a company agent is out of reach of the plugins employees install. The answer is no, and two cases remain open.

The sec-default mod in Claude Code guards the `agent.report` event by the subject's pinned `e.provider.tier`. It sends the event past the `user` tier, where a person's plugins run, only when that tier is the organization's `prepend` or `append`.

The first open case is a fork of an organization's agent. It reads as `core`, so its report passes through the chain, user tier included. The second comes from how forked skills and commands are labelled: `provider` is that skill's or command's. A person's own skill or command whose `agent:` names an organization's agent reads as `user` at `agent.report`, so the mod does not continue past the user tier for it.